**Delivery** is the Claude Console column that shows the state of each OpenTelemetry destination, the OTLP endpoint that receives Claude API spans. Two of its states reveal more when you hover over them. **Failing** appears when a delivery fails, and hovering displays the last error. Hovering over **Disabled** displays why the destination is disabled. The state can lag by up to a minute.